**Q: Client sends my MCP server a bogus task ID. What code do I return, and on which methods?**

Return JSON-RPC error `-32602` (Invalid params). SEP-2663, the MCP Tasks Extension proposal created 2026-04-27, assigns that code to an invalid or nonexistent `taskId`, the identifier of an asynchronous task. The strength of the rule depends on the method: servers MUST return it for `tasks/get` and SHOULD return it for `tasks/update` and `tasks/cancel`.

```json
{
  "jsonrpc": "2.0",
  "id": 70,
  "error": {
    "code": -32602,
    "message": "Failed to retrieve task: Task not found"
  }
}
```

This is the design as accepted in a Final SEP, and protocol changes made after finalization appear in the current MCP specification.